Safety Case files are updated in place by Anthropic, for example when a case closes. In Enterprise Frontier Safeguards (beta), such a file is the JSON request to investigate messages that lands in your Case bucket. Don't move it or edit it, and don't delete it while its `status.type` is `open`. If Anthropic can't find a valid file, it doesn't write a closed one.